A Zoom chatbot that needs a token for message operations receives a response like this one:

```json
{
  "access_token": "eyJ...",
  "token_type": "bearer",
  "expires_in": 3600,
  "scope": "imchat:bot",
  "api_url": "https://api.zoom.us"
}
```

It gets that token by sending `POST https://zoom.us/oauth/token?grant_type=client_credentials` with the header `Authorization: Basic {Base64(ClientID:ClientSecret)}`. The Zoom plugin's zoom-oauth skill, in anthropics/knowledge-work-plugins, calls this flow Client Authorization and limits its use to chatbot message operations.